**Q: I assume that if I have a lot of Skills, Claude reads all of them in full at the start of every task. Is that how it works?**

No. Skills, the folders of instructions, scripts and resources that Claude loads when relevant, use what Anthropic calls progressive disclosure, meaning content arrives in stages. According to Anthropic's "Skills explained" guide of March 5, 2026, Claude scans the available Skills for relevant matches when it encounters a task. Metadata loads first, at ~100 tokens, which is just enough for Claude to know when a Skill is relevant. A Skill's full instructions (<5k tokens) load when they are needed. Any files or scripts bundled with the Skill load only as required.